**Why a Zoom Contact Center channel won't open or shows no engagement data**

A channel UI that fails to open in Zoom Contact Center has three suspects: an invalid `entryId`/`apiKey` credential, initialization that was skipped, or a service mapped to the wrong channel. An empty result for engagement data in a Contact Center app suggests something else, either capabilities left out of the SDK `config` or an app running in the wrong runtime context. Both diagnoses come from the Fast Decision Tree in the Contact Center runbook of the partner-built Zoom plugin, in Anthropic's knowledge-work-plugins repository.